Git history, ordinary code review and easier collaboration among several contributors all follow when a proposal is a file kept next to the specification it concerns. Python Enhancement Proposals (PEPs) are one successful process of this kind. The Model Context Protocol adopted the same file-based approach for its own proposals, SEPs, so that authoritative text is versioned with the code and fits naturally into the specification repository. The decision is recorded in SEP-1850, PR-Based SEP Workflow (2025-11-20), which is Final and does not reflect later changes.